`supportsFastMode`, the `inferenceModels` field that lets users enable fast mode in Code sessions of Claude Desktop on third-party (3P) 20.10192.0 or later, works on the Claude API, on Google Cloud's Agent Platform, and through an LLM gateway. The provider has to offer fast mode for the marked model. Refusals are handled in two ways. If the Claude Console organization doesn't allow fast mode, or Google Cloud refuses a fast request, the session carries on at standard speed. If the Claude API or the gateway refuses fast mode for the model, messages can fail until the user switches fast mode off.